**Keeping bug work in the thread where it was reported**

When the request, the progress updates and the outcome all belong next to the original bug report, the place to start is that Slack channel or thread. A message pasted there sets Claude working in an isolated workspace, and its updates come back to the same thread. Depending on the wording, the outcome may be a writeup of the root cause, a draft pull request, or an ongoing watch that triages incoming reports. Such a message, addressed to `@Claude`, is a Claude Tag bug-fix prompt.